If an end customer contacts you asking for a new link to Anthropic's Verification Portal, the portal may have prompted the request. It directs customers back to the platform when the enrollment link for their user profile expires before an admin or owner has both opened it and logged in. The text they see in that case reads **This invitation has expired**.